A Zoom Team Chat chatbot can let a user type an answer or pick one from a menu. Typed answers come through a text input field, the `form_field` component:

```javascript
{ "type": "form_field", "editable": true, "text": "Enter your name" }
```

Menu choices are written as `{ "text": ..., "value": ... }` objects in a `select_items` array, which belongs to the select menu component called `dropdown`:

```javascript
{
  "type": "dropdown",
  "select_items": [
    { "text": "Option 1", "value": "opt1" }
  ]
}
```

Both shapes are given in the Message Card Components Reference of the partner-built Zoom plugin in Anthropic's knowledge-work-plugins repository.